A refused save when attesting again to a security control on the Security posture page in claude.ai can be a protective measure. The earlier attestation may have a written answer that predates data-handling settings that now stop the organization from saving comments. That answer is still stored, although the page no longer shows it. To guard this hidden comment, the page usually declines the new attestation.